**Q: `pip` error in Claude Science: index `does not provide upload-time metadata`. Meaning? Fix?**

The message means `pip` has no way to check how old the releases on that package index are. Release age matters here because some Python installs in Claude Science (beta) skip PyPI releases that are less than seven days old, in case a release was hijacked, and this index doesn't supply the upload times that `pip` would check. To fix it, ask Claude to retry the install, with a message such as "Please retry that install."